An organization-scoped API key linked to a user or a service account is accepted on most endpoints of Anthropic's Admin API, as an alternative to an Admin API key (`sk-ant-admin...`). The default SDK client and the `ant` CLI read it from `ANTHROPIC_API_KEY`. The OAuth-only endpoints reject it, as they do any API key. Workspace-scoped keys are treated differently: among the `/v1/organizations/*` endpoints, they work on `GET /v1/organizations/me` alone.